An IT lead at a university lab reviews a workspace's member list and sees six names she never added. Before emailing everyone with admin rights, she wants to learn how those people got in.

The Claude Compliance API logs each addition as `platform_workspace_member_added`. She requests `GET /v1/compliance/activities` with `activity_types[]=platform_workspace_member_added` and reads the results. In every record, `user_id` is the tagged ID of the person who was added and `workspace_id` identifies the workspace.

The optional `source` field separates the automatic cases. It reads `claude_code_sign_in` when the member was added automatically because they signed in to Claude Code, and it is absent otherwise. If her six researchers show that value, signing in to Claude Code put them there. For records with no `source`, the `actor` is the field to check.